**Finding out what stopped Claude in Slack**

Desmond, an office manager, asks Claude in Slack to handle errands such as gathering background from old threads. When Claude held back from an action, he could not tell whether to approve something, request access or simply confirm. He also found lookups slow.

The Claude Code 2.1.268 release notes (September 10, 2026) reported two improvements to Claude Tag, the Slack integration. When an action is blocked, Claude began saying which of three things stopped it: a permission check, its own decision to confirm first, or missing access. Desmond reads the stated cause and responds to that one.

Reply speed improved too. Claude began running several read-only lookups, such as searching Slack, reading a thread and finding people, at once instead of one after another. That change covered read-only lookups.